Five deductions separate Gross Profit from EBIT (earnings before interest and taxes): S&M, G&A, R&D, D&A and stock-based compensation (SBC). Gross Profit itself is Net Revenue, the top line shown with a growth %, less Cost of Revenue. A percentage of Net Revenue appears under Cost of Revenue, S&M, G&A, R&D and SBC, and margin lines accompany four profit measures, namely Gross Profit, EBIT, EBITDA and Net Income. Anthropic's anthropics/financial-services repository sets this income statement layout in the formula reference of its 3-statement-model skill.